Tomasz maintains a data pipeline and has spent months teaching Claude Code his project's conventions from the terminal. Before trying the Code tab in the Claude Desktop app, he starts copying those instructions into a text file so he can paste them in again.

The copying is unnecessary. The Claude Code CLI and Claude Desktop share project memory through CLAUDE.md files, so the instructions he keeps there apply in both. His auto memory notes are also available in both by default, as long as he works in the same repository or folder on his computer.

One exception matters because Tomasz uses Windows. Notes from a WSL session usually stay separate from notes saved outside WSL. If a note from a WSL session seems to be missing when he works outside WSL, that separation is the likely reason.